**`BatchCreateUsers`, `BatchUpdateUsers` and `batchDeleteUsers`**

The Zoom Contact Center API has three batch operations for user profiles, and they do not all share a path. `BatchCreateUsers` batch creates profiles with POST on a dedicated `/batch` path. `BatchUpdateUsers` batch updates profiles with PATCH on the users collection itself. `batchDeleteUsers`, which starts with a lowercase letter, batch deletes profiles with DELETE on that same collection path.

```
POST   /contact_center/users/batch  BatchCreateUsers
PATCH  /contact_center/users        BatchUpdateUsers
DELETE /contact_center/users        batchDeleteUsers
```